Tuning the tone of a museum's exhibit-label writer takes dozens of small edits a day. After every upload of the revised instruction folder, the developer copies a new revision identifier into her Python test script by hand, and she sometimes forgets and tests the old text.

The folder is a custom Agent Skill on the Claude API, and the copying step is unnecessary while she iterates. Setting `version` to `"latest"` in the `container` parameter of the Messages request makes each call pick up the Skill's newest version automatically:

```python
container = {
    "skills": [
        {
            "type": "custom",
            "skill_id": "skill_01AbCdEfGhIjKlMnOpQrStUv",
            "version": "latest",
        }
    ]
}
```

This setting is meant for development. When the label writer goes into production, she should pin a specific version ID instead, because `"latest"` would let any new upload in the workspace change the deployed behavior at once.